Letting `web_fetch` or `web_search` reach a site under `limited` networking in Claude Managed Agents has a side effect: the session's sandbox container gains access to that site too. The reason is that the permission is granted through the environment's `allowed_hosts` list, which also controls sandbox egress. An entry made only with the web tools in mind therefore widens what the sandbox can reach.